After a message is flagged, Claude Code can switch models automatically. Version 2.1.312 widened this behavior to include model names that Claude Code doesn't recognize, so a session running on a custom deployment name is now covered too. A user who does not want these automatic switches can disable them with one variable set to `1`:

```
CLAUDE_CODE_DISABLE_REFUSAL_FALLBACK=1
```